**No-project-ID rows: outside usage, other products and Research**

The no-project-ID rows of a Usage and Cost Analytics API report grouped by project and project tag (beta, header `analytics-usage-cost-2026-08-24`) include, among other things:

- usage outside any project, even where the chat or session has a tag
- usage from products that don't record a project
- a portion of the cost of each claude.ai Research run

For Research, the chat's own messages remain counted under the chat's project.